A bioengineer has a rough concept for a new project and wants to know how long careful early planning would take and what documents he would hold at the end.

The first four of the nine component skills in the scientific-problem-selection skill (Bio-Research plugin, Anthropic's knowledge-work-plugins GitHub repository) cover that early stage, each with an output and a time estimate. Skill 1, Intuition Pumps, generates high-quality research ideas and yields a Problem Ideation Document in about 1 week. Skill 2, Risk Assessment, identifies and manages project risks, producing a Risk Assessment Matrix in 3-5 days. Skill 3, Optimization Function, defines success metrics in an Impact Assessment Document over 2-3 days. Skill 4, Parameter Strategy, decides what to fix versus keep flexible and takes 2-3 days to produce a Parameter Strategy Document.